**Working with DataCamp custom tracks from an AI assistant**

Building a custom track corresponds to `create_custom_track`, changing it to `edit_custom_track`, and archiving it to `archive_custom_track`. Two tools are named for retrieval: `get_custom_track` for the track itself and `get_custom_track_enrollees` for those enrolled in it. A sixth, `create_custom_track_external_resource`, is named for creating an external resource for a track. All six appear among the tools of the DataCamp plugin in the Claude marketplace.